A landscaping contractor named Aiyana knows which companies she wants to reach but not who at each one signs off on a contract. The sourcing guide for the lead-finder skill, part of Anthropic's Small Business plugin, says to pull contacts by job title rather than by name. For small and medium-sized business (SMB) targets, it lists five decision-maker titles worth searching: owner, president, general manager, operations manager, and facilities manager.

The guide adds a caution: titles vary enormously by trade. It therefore says to check what the business owner's existing contacts are called and to search for those titles. If the people who already hire Aiyana carry a title outside the standard five, that title is the one to look for at new companies.